**How a Team or Enterprise member can tell whether they have the new projects**

To check for access, a member of a Claude Team or Enterprise organization can click "New project" in chat or Cowork and look for a switch labeled Project coordinator. Seeing it means they have the new version of Claude projects, a beta that the organization's owners decide whether to enable. Projects that already exist on these plans move to that version only if their creator upgrades them; otherwise they stay on the current version.